"Can the client assert a habitability defense to the eviction based on the broken heater, and if so, does it offset the rent owed?" is how an issue should look in a clinic's case analysis memo, whereas the single word "habitability" is not enough. Several such questions in one case mean several separate IRAC (Issue, Rule, Application, Conclusion) blocks. That framing step opens the workflow of `memo`, a skill in Anthropic's Claude for Law School Clinics (legal-clinic) plugin.